**Q: Experienced with Terraform, new to Anthropic federation. What decides the workspace when the provider runs on a federation profile?**

The federation rule behind the profile decides it. When the rule has a single workspace, the Anthropic Terraform provider acts in that workspace.

When the rule covers more than one workspace, or all of them, the choice falls to the `workspace_id` setting inside the profile file. The argument with the same name in the provider block doesn't select anything in this case. It only checks the result, and the provider stops with an error on a mismatch.

The exception is a federation token whose only OAuth scope is `org:admin`. That is an organization-level credential, and a provider block using it can't set `workspace_id` at all.